**Q: What information comes back when I look up a skill through the Claude API?**

A successful call to the Get Skill endpoint (`GET /v1/skills/{skill_id}`) returns HTTP 200 with a JSON Skill object. The example response contains seven fields: `id`, `created_at`, `display_name`, `latest_version_id`, `source`, `type` and `updated_at`.

```json
{
  "id": "skill_01JAbcdefghijklmnopqrstuvw",
  "created_at": "2024-10-30T23:58:27.427722Z",
  "display_name": "display_name",
  "latest_version_id": "latest_version_id",
  "source": {
    "type": "custom"
  },
  "type": "skill",
  "updated_at": "2024-10-30T23:58:27.427722Z"
}
```

The values of `display_name` and `latest_version_id` here are placeholders. All of the fields are strings in this example except `source`, which is a nested object.